AI Fluency for Scientists (beta) on Claude Academy is organized into six sections, in this order:

1. "Lay the groundwork"
2. "Give AI the context and goals it needs"
3. "Build good habits for working with AI"
4. "Learn to work agentically"
5. "Find the edge of Claude's evolving capabilities"
6. "Set benchmarks for the progress that matters to you"